**Some of our files sit on a network share and can't carry a Purview label. I assume that means Claude for Office can't be blocked on them?**

They can be blocked by location instead. In `access_policies`, the add-in's list of allow/deny statements, an open document can be identified by its file path. Write a `deny` on `addin.access`, the switch for whether the add-in runs on the open document, and give the `open_file` resource a `file_path` identifier with the `startsWith` operator and a path prefix:

```json
{
  "effect": "deny",
  "action": "addin.access",
  "resource": {
    "type": "open_file",
    "identifiers": [{ "type": "file_path", "startsWith": "//fileserver/restricted/" }],
    "description": "Restricted share"
  }
}
```

This shape is meant for files that can't carry a sensitivity label.